# Four mistaken assumptions about customer-owned storage

Enterprise Frontier Safeguards (EFS), in beta on Claude Platform, can use a bucket that you own. The Admin API calls this External Storage. Each assumption below is followed by what actually happens.

**"CloudTrail Event history lists every object that Anthropic touches in my S3 bucket."**
It lists the times Anthropic assumes your IAM roles. Reading, writing, and deleting objects are Amazon S3 data events, a category that **Event history** leaves out. Capturing them requires turning on data event logging for the bucket, and AWS charges for it.

**"Only the first record of a session tells me why Anthropic connected."**
The AWS CloudTrail record of an assumed role carries a source identity, which names the kind of work. That source identity also travels with each later call made in the session.

**"An error about `inference_data_privacy` means I misspelled a field."**
The attach and detach requests say that `inference_data_privacy` isn't a valid field when the beta header is absent. Add the header first. If your organization has EFS access, the header is present, and the message persists, contact your Anthropic account team.

**"A valid credential is enough to set up External Storage."**
Setup requests return an error until the organization has access to EFS, and they return one whenever the beta header is missing. An access token has a further requirement: without the `org:admin` scope, the requests fail.

When every setup request fails, check EFS access, the beta header, and the token's scope. When the question is what Anthropic did in an Amazon S3 account, start with the role records and their source identities, and remember that object-level activity appears only with data event logging enabled.